An agent that has finished gathering data with its tools may need different instructions for the next phase, such as writing a report. In Claude's beta SDK tool runner, editing the original system prompt can fail, since the runner has already sent it. Provided the model supports mid-conversation system messages and tool changes, the supported route is to take over the message history and place a new system message right after the current turn's tool results.